**How to roll out the production `prefix_mismatch_behavior` setting on the Claude API**

Preserved thinking is the Claude API check that ties each `thinking` block to the system prompt, tools and earlier messages that produced it. It applies to models such as Claude Fable 5.2, Claude Mythos 5.2, Opus 5.5+, Sonnet 5.5+ and Claude Haiku 5.5. The field `prefix_mismatch_behavior` says what happens when the history sent back no longer matches: `"error"` fails the request, and `"drop_block"` loses the reasoning after the edit. During a migration, roll it out in this order.

1. Fix the causes first. The production setting is a separate change, and it comes after all the others.
2. Replay your test slice, the set of captured conversations used for measurement. Go ahead only when it shows zero new dropped thinking blocks for each cause you fixed.
3. Check what is left. If any cause has been measured but is still unfixed, `"error"` must stay out of production.
4. Get explicit approval for the change, then write `"error"` or `"drop_block"` into the request. Never omit the field. Defaults vary by model and by surface, and with no value the check may be recorded without being applied.
5. Put `"error"` in CI. Replay one multi-turn capture for each traffic class with it, so a code change that starts editing earlier turns breaks the build.
6. Add the production alert. Trigger it on the first `prefix_binding_mismatch` entry in each conversation. A raw count of entries overstates the damage, since one stale block fails again on every later request that replays it.

Note in the migration report where the setting lives, along with the CI replay and the alert.